**Is a Cowork project's memory kept separate?**

*I thought project memory was sealed off from everything else. Our Claude Desktop uses the company's own model provider. Is it?*

Not by default. Where an organization deploys Claude Desktop with its own model provider, Claude inside a Cowork project can read what it remembers about you, and in chats and tasks outside projects it can read your projects' memory. It can't change either memory from there.

This sharing is on for every project, including ones you already had, until you switch it off. Open **Memory** on the project's page and turn off **Use account memory**. If your organization has turned on the project coordinator, the switch sits in the project's settings, under **Memory**.